Moving from Manual, the indicator's label for the `default` permission mode, to `acceptEdits` in Claude Code takes a press of `Shift+Tab`; further presses reach `plan`, `bypassPermissions`, and `auto` where available. Look at the screen before pressing, since the key does not always change modes. A plan waiting at the approval prompt gets approved by it. A file permission prompt responds by closing its comment field if one is open, and otherwise by selecting the choice that permits the action for the remainder of the session, when that choice is offered.